Both `aws_region` and `aws_account_id` appear in two kinds of provider block for the Anthropic Terraform provider (beta): the one for Claude Platform on AWS and the one for Claude Managed Agents on Amazon Bedrock. The Claude Platform on AWS block adds `workspace_id`. Each block below belongs in its own configuration, and the `var.` values are declared string variables.

```hcl
provider "anthropic" {
  platform       = "aws"
  aws_region     = var.aws_region
  aws_account_id = var.aws_account_id
  workspace_id   = var.workspace_id
}
```

```hcl
provider "anthropic" {
  platform       = "bedrock"
  aws_region     = var.aws_region
  aws_account_id = var.aws_account_id
}
```